**`runtimeExecutable` and `runtimeArgs` in `.claude/launch.json`**

`runtimeExecutable` names the command that starts a preview server in the Code tab of the Claude Desktop app, and `runtimeArgs` lists the arguments passed to that command. Both belong to an entry in the `configurations` array of `.claude/launch.json`, the file that configures preview servers. Use the pair to start a dev server through a package manager. The following configuration runs `npm run dev`:

```json
{
  "version": "0.0.1",
  "configurations": [
    {
      "name": "my-app",
      "runtimeExecutable": "npm",
      "runtimeArgs": ["run", "dev"],
      "port": 3000
    }
  ]
}
```